**Freeing a host held by a credential the API can't edit**

Some Bundle credentials are read-only to the Claude Tag API, a beta for Claude Enterprise organizations, and only claude.ai can change them. If one covers a host you put in `allowed_hosts`, you have two ways forward: omit the host, or open claude.ai and take the host off that credential. Trying to fix it by updating or deleting the credential over the API won't work. The overlap is reported as `credential_host_in_use` (`409`), and a direct update or delete attempt as `credential_read_only` (`400`).